Drone pilots using a flight planning assistant see a "looking for the right tool" spinner while the reply streams. The developer currently hides it on a fixed timer and wants a real signal, along with the names of the tools that were found.

With the tool search tool in a streamed Messages API response, the stream pauses while the search runs. The results then arrive in a new `content_block_start` event whose block has type `tool_search_tool_result`. Its `tool_use_id` matches the `srvtoolu_...` ID of the search call, which ties the result to the right spinner. Its `content` is a `tool_search_tool_search_result`, and `tool_references` lists the discovered tools.

```sse
event: content_block_start
data: {"type": "content_block_start", "index": 2, "content_block": {"type": "tool_search_tool_result", "tool_use_id": "srvtoolu_xyz789", "content": {"type": "tool_search_tool_search_result", "tool_references": [{"type": "tool_reference", "tool_name": "get_weather"}]}}}
```

The app hides the spinner on this event and displays each `tool_name`. An empty `tool_references` array means nothing matched.